Differentiation matrices and sales talk tracks come from a competitive intelligence skill, while suggested agendas and discovery questions come from a call prep skill. Company intel and key contacts are the output of account research, pipeline alerts arrive in daily briefings, and outreach is drafted research-first. Each of these skills switches on automatically when it is relevant, and all of them belong to the Sales plugin for Claude.